While browsing a third-party catalog of Model Context Protocol (MCP) servers, Aiko, a product manager, spots a listing whose description looks misleading. She starts drafting a complaint that quotes the official project's removal rules, then pauses to ask whether those rules even cover the site she is on.

They may not. The MCP Registry moderation policy applies to the official MCP Registry at `registry.modelcontextprotocol.io`, which is in preview. A subregistry, meaning a downstream registry such as the GitHub MCP Registry, may set a moderation policy of its own. When the question is about content shown on a particular subregistry, the right step is to contact that subregistry directly. Aiko should send her concern to whoever runs the catalog where she found the listing.